**Q: Fable vs. Mythos: does one cost more, and can anyone use both?**

Matching versions carry the same base price per MTok (million tokens). Claude Fable 5.2 and Claude Mythos 5.2 are each $8 input and $40 output. The earlier four, Claude Fable 5.1, Fable 5, Mythos 5.1 and Mythos 5, are each $10 input and $50 output, so the 5.2 versions are the cheaper ones.

Access is where they part ways. Claude Mythos 5.2, 5.1 and 5 have limited availability: only organizations verified through Anthropic's verification programs, such as the Cyber Verification Program, can use them. To request access, apply to whichever program covers your use case. The three Fable models aren't marked with that limitation.